**Filling in clinic forms after the legal-clinic v2 rebuild**

A law student who wants a clinic form populated by the legal-clinic plugin (Claude for Law School Clinics, in Anthropic's anthropics/claude-for-legal repository on GitHub) should type `/draft` followed by the type of document:

```
/draft [document type]
```

That job once belonged to a separate skill. The v2 rebuild of the plugin merged it into the draft skill under `skills/draft/`, and the old skill, named `form-generation`, is now marked as deprecated.